Bad join parameters, a duplicate operation and an unavailable service are the three join failures that the partner-built Zoom plugin's guide to the Zoom Video SDK for Web distinguishes. An app tells them apart by reading `error.type` after `await client.join(topic, signature, userName, password)` fails. A duplicate operation corresponds to `INVALID_OPERATION`, an unavailable service to `INTERNAL_ERROR`, and invalid join parameters to `INVALID_PARAMETERS`.

```javascript
switch (error.type) {
  case 'INVALID_OPERATION':
    console.error('Duplicate operation:', error.reason);
    break;
}
```